**A non-empty `objects` or `refs` folder seems to be missing in Claude Code**

When a new `objects` or `refs` folder that held files disappears after one of Claude's sandboxed commands, Claude Code may have renamed it with everything inside preserved. Under Bash sandboxing, the feature that limits Claude's shell commands, look in the same parent folder for a name of the form `<name>.claude-sandbox-quarantine-<hex>`. Restoring it takes three actions: end the Claude Code sessions in that parent folder, take the `HEAD` file or symlink out of it, and give the quarantined folder its old name again.